**Side by side: two ways to read what a Managed Agents session wrote**

In Claude Managed Agents (beta), an agent in a cloud environment leaves its results in `/mnt/session/outputs/`. The Files API captures that directory automatically; self-hosted sandboxes do not have it, so neither route below describes them. A host application can reach the files through a session-scoped listing or, failing that, through the conversation.

| | Files API listing | Follow-up message |
|---|---|---|
| Mechanism | List files with the `scope_id` filter, then download them | Send a `user.message` asking the agent to `read` each file under `/mnt/session/outputs/` and return the contents |
| Delivery | File downloads | Streamed `agent.message` text |
| Role | Primary path | Fallback to get unblocked |
| Constraints | Needs the beta header; SDK typing depends on version | Text files only; costs output tokens |

The listing route has two prerequisites. Filtering by `scope_id` needs the `managed-agents-2026-04-01` header, which `client.beta.files` does not add. SDK callers pass `betas: ["managed-agents-2026-04-01"]`, raw HTTP callers send `anthropic-beta: managed-agents-2026-04-01`, and users of the `ant` CLI run:

```
ant beta:files list --scope-id <session_id> --beta managed-agents-2026-04-01
```

The second prerequisite is the SDK version. `scope_id` is typed in `@anthropic-ai/sdk` 0.88.0 and later for TypeScript, and in `anthropic` 0.92.0 and later for Python. Earlier releases do not type it.

The message route is meant for the cases where `scope_id` filtering is unavailable, either because the SDK is too old or because the endpoint returns an error. It can return a Markdown summary, but a binary file such as a PNG chart is outside its reach.